No errors appear in the logs of a chess-coaching service, which is why the developer assumed his import worked. He had taken lesson transcripts from a partner club, produced under the club's own unlinked account, and continued them from his account on Claude Sonnet 5.5 (`claude-sonnet-5-5`), sending the saved reasoning along.

A successful response proves nothing about that reasoning. Claude's reasoning travels in thinking blocks, and under the September 28, 2026 release, blocks from Claude Sonnet 5.5 worked only in the account that produced them or in one linked to it. When another account sent such a block, the API dropped it before the model saw it, and the request still succeeded.

So the imported lessons ran without the club's thinking blocks. The developer should treat them as absent for these transcripts. Blocks from models earlier than Claude Sonnet 5.5 were not affected.